Who can ship an update to a plugin, and from where? In a `manual` marketplace the answer turns on ownership. When a member owns the plugin, that member stores the new version in claude.ai, and no upload from the Claude Plugins API is possible. When the organization owns it, the new version is uploaded with the Plugins API's Create a version endpoint. An unpinned plugin can be taken away from members by content scanning after such an upload, so check whether the plugin is pinned beforehand.